**Why a multi-minute test run can be cut short by API errors**

A tool call that takes minutes can outlive the retry window of the sample Python loop for async tools on the Claude Messages API. Ten retries, up from the SDK's default of 2, normally pass in less than a minute, though the time grows when the API specifies how long to wait. Two outcomes end the loop: the final retry fails, or the SDK doesn't retry that error at all. Either way, the running work is then stopped by the program's `finally` block. The retry count comes from `anthropic.Anthropic(max_retries=10)`.